**Deployment write routes all use `POST`**

Deployments on Claude Models on Google Cloud (Anthropic managed) have six write routes, each tied to its own IAM permission:

```
POST /v1/deployments                          deployments.create
POST /v1/deployments/{deployment_id}          deployments.update
POST /v1/deployments/{deployment_id}/archive  deployments.archive
POST /v1/deployments/{deployment_id}/run      deployments.run
POST /v1/deployments/{deployment_id}/pause    deployments.pause
POST /v1/deployments/{deployment_id}/unpause  deployments.unpause
```

The predefined roles `roles/claude.admin` and `roles/claude.user` include all six. With `deployments.get` and `deployments.list`, the group totals eight permissions, and none of the eight is a delete permission.